Kenji is moving from another coding agent to Claude Code. His old setup includes an `AGENTS.md`, a handful of custom commands, two MCP servers and some skills, and he expects to lose an afternoon rebuilding all of it.

Claude Code's `/import` command is built for this move, provided his previous agent is one it supports. It appends a copy of instruction files such as `AGENTS.md` to the matching `CLAUDE.md`, which is the instruction file Claude Code reads each session. It also carries over MCP servers, commands, subagents and skills.

The instruction text is copied once. If Kenji intends to keep editing `AGENTS.md` as a file shared with other tools, an `@AGENTS.md` import line in `CLAUDE.md` serves that purpose, while `/import` suits bringing the whole configuration across.